Finding out which model powers a Claude Managed Agents agent, and how that model is configured, takes four read-only fields in Terraform. The identifier is in `id`, and the configuration is in `effort`, `inference_geo` and `speed`. The Anthropic provider groups them under the `model` attribute of its `anthropic_beta_agent` data source.

```hcl
output "model_config" {
  value = data.anthropic_beta_agent.lookup.model
}
```